The Meeting SDK macOS 5-Minute Preflight Runbook, from the partner-built Zoom plugin in the anthropics/knowledge-work-plugins repository, has a step named "Confirm Cleanup + Upgrade Posture". For cleanup, it says a Zoom Meeting SDK macOS app should leave the meeting and release SDK resources cleanly, and remove listeners and subscriptions during component or app teardown. For upgrades, it says to re-check quarterly version enforcement windows before release updates.